**`prompt` and `trigger_phrase`**

The `prompt` input of the Claude Code GitHub Action (`anthropics/claude-code-action@v1`) holds the instruction for an automated run. With it set, Claude runs on the event and does not wait for a mention:

```yaml
prompt: "Generate a summary of yesterday's commits and open issues"
```

With `prompt` left out, the action waits for the trigger phrase to appear in a comment. That phrase is set by `trigger_phrase`, whose default is `@claude`.